The `otlpContentCapture` device key has three states for a Cowork session on the user's computer, on current Claude Desktop versions, when the organization has no saved **Content capture** selection. Unset, OpenTelemetry events carry metadata only. Set to `[]`, they also carry metadata only. Set to a list of categories, they by default carry that content, plus model response text when `userPrompts` is listed. On first-party deployments, some older Claude Desktop versions send user prompt text, model response text, and `toolDetails` content with the key unset. Monitoring requires a Team or Enterprise plan.